An elevator maintenance company's platform engineer needs a fresh credential for the link behind a service-history assistant, and has to write a request to whoever administers the organization in claude.ai.

For a Claude Enterprise MCP tunnel, that credential is a connect token, and the request goes to an Owner or Primary Owner. It should ask the Owner to do four things:

1. Open the tunnel's page from **Organization settings > Tunnels** in claude.ai.
2. Create a token under **Connect tokens**. Every token needs its own name, so include the date.
3. Send the token through the secrets manager, since it is shown only once.
4. Leave the old token active, because an install of the tunnel stack disconnects when its token is revoked.

The engineer then records the new token's expiry and switches each install that uses the old one.